**Rollout checklist for Access Transparency**

Work through these items before expecting events from Access Transparency, the feature that reports human access by Anthropic personnel to your prompts and responses as audit events in the Compliance API.

- [ ] **Confirm eligibility.** Only eligible customers can have the feature. Your contract terms or your Anthropic account representative will tell you whether you qualify.
- [ ] **Pick the route that fits.** For coverage of the whole organization, contact the account representative. Anthropic checks that you meet the eligibility criteria and enables the capability at the organization level, which covers all workspaces.
- [ ] **Check whether a request is needed at all.** Organizations with Enterprise Frontier Safeguards or Enterprise Data Controls don't have to ask. For them, Access Transparency turns on automatically for a workspace after they take certain steps there. This applies on Claude Platform, Claude Platform on AWS and Claude Models on Google Cloud (Anthropic managed).
- [ ] **Tell administrators there is no off switch.** Neither the Claude Console nor the API offers a way to turn Access Transparency off.
- [ ] **Make sure the Compliance API is on.** If it is off for your organization, turn it on and create a key first.
- [ ] **Reuse what you have.** The `anthropic_access` activities that record staff views land in the existing Activity Feed and are read with the existing Compliance Access Key. Budget no work for a new endpoint or new credentials. Audit, export and SIEM integrations already built on the Compliance API continue to apply.